**Authentication history page in the Claude Console**

The authentication history page, at `https://platform.claude.com/keys/workload-identity?tab=history`, shows the deny reason for a failed Workload Identity Federation exchange. It is needed because the Claude API's failure response can be opaque: status `401`, type `authentication_error`, and the message `Authentication failed`. A developer whose AWS workload receives that response opens this page to learn why the token was rejected.